**Q: Our finance analyst wants to look at Claude Desktop usage numbers. Do I have to make her an Owner? And where does she click?**

She doesn't need to be an Owner. In a Claude Desktop third-party (Desktop 3P) deployment, the **Desktop usage** page opens for members with the Primary Owner, Owner, or Admin role. It also opens for members whose role from the **Admin roles** page includes the **Analytics** permission, so a role with that permission is enough for her.

She can reach the page in two ways: go to **Organization settings > Desktop 3P > Desktop usage**, or click **Analytics** in the user menu on claude.ai. Turning on usage reporting, which is off by default, still takes an Owner or Primary Owner.